**Q: I've got some notes in Markdown and want them saved as a Zoom Doc using the Zoom plugin for Claude. What do I call, and where will the doc end up?**

Call `create_file_with_content` on the plugin's Zoom Docs MCP server, `zoom-docs-mcp`. The plugin's tool reference lists its verified scope as `docs:write:import`. Only `content`, a Markdown string, is required. The optional `file_name` names the new document, and the optional `parent_id` gives a parent file or folder ID. Leave `parent_id` out and the document goes under My Docs, as it would with these arguments:

```json
{
  "content": "# Planning notes\n- Draft the agenda",
  "file_name": "Planning notes"
}
```

A successful call returns `file_id` and `file_link`.